**Marking non-routine deadlines for verification**

For any non-routine deadline, a law school clinic student using the legal-clinic plugin is advised to calendar it with the marker `[VERIFY: confirm against local rule]`. One reason given is a limit of the tracker: a date entered in conflict with local rules goes undetected. The advice and the admitted limit both come from the `/deadlines` skill, which the plugin ships in Anthropic's GitHub repository anthropics/claude-for-legal.